`plan-zoom-product` and `setup-zoom-oauth` are two destinations in the routing table of `start`, the entry skill of the partner-built Zoom plugin for Claude in anthropics/knowledge-work-plugins. The table pairs what a user wants to do with the skill that should handle it. `plan-zoom-product` receives users who want to choose the right Zoom surface for a new project. `setup-zoom-oauth` receives users who are setting up OAuth, tokens, scopes or app credentials.